`mcp_servers` defines the MCP servers of a Claude Managed Agents (beta) session, and an `mcp_toolset` entry in `tools` refers to one by name. This Python update gives an `idle` session the Linear server next to the agent toolset, with web tools off:

```python
client.beta.sessions.update(
    session.id,
    agent={
        "tools": [
            {
                "type": "agent_toolset_20260401",
                "default_config": {"permission_policy": {"type": "auto"}},
                "configs": [
                    {"name": "web_fetch", "enabled": False},
                    {"name": "web_search", "enabled": False},
                ],
            },
            {"type": "mcp_toolset", "mcp_server_name": "linear"},
        ],
        "mcp_servers": [{"type": "url", "name": "linear", "url": "https://mcp.linear.app/sse"}],
    },
)
```

Each of the two arrays fully replaces the one that the session had.